Release 1.19.0 of the TypeScript package `@anthropic-ai/sdk` brought permission policies to custom tools in Claude Managed Agents, a beta API under `client.beta`. A custom tool is one that your own client code executes when the agent calls it. The reference custom tool loop, Anthropic's sample client for answering those calls with restarts and retries handled, needs 1.19.0 or later. After installing the package, confirm that the resolved version meets that floor.

```bash
npm install @anthropic-ai/sdk
```